The Smartling MCP server, offered as a plugin in the Claude marketplace, can translate text from within an AI assistant. Its listing says the translation is instant and is performed with Smartling's MT API. The request applies three things belonging to the user: their glossary, their style guide and their preferred terminology. Smartling itself is a cloud-based translation management platform.